`created_at`, `updated_at` and `archived_at` are the timestamps on a federation rule, the Claude API object that binds an external OIDC identity to Anthropic. The beta Update Federation Rule endpoint returns each one alongside a matching actor field: `created_by_actor_id`, `updated_by_actor_id` and `archived_by_actor_id`. Using the endpoint takes an OAuth access token with the `org:admin` scope; Admin API keys are refused.

```json
{
  "archived_at": "2019-12-27T18:11:19.117Z",
  "archived_by_actor_id": "archived_by_actor_id",
  "created_at": "2024-10-30T23:58:27.427722Z",
  "created_by_actor_id": "created_by_actor_id",
  "updated_at": "2024-10-30T23:58:27.427722Z",
  "updated_by_actor_id": "updated_by_actor_id"
}
```